Where should Claude search for deferred-work markers, and which model should review the fixes? In Anthropic's Claude Code Migration Kit, a user answers both questions by filling in placeholders. The reviewing model is taken from the Model plan signed off at the feasibility gate and goes into `[reviewer model]`, while the code to search goes into `[target tree]`. These are the only two placeholders in "06 — Post-parity burndown", the prompt run after the Step 6 done-gate.